A game studio wants the complete dialogue script for a sprawling quest line, estimated at 200k tokens, produced as one piece. A colleague recalls a beta header for very long outputs and suggests adding it to the studio's Claude Fable 5.1 requests.

Claude Fable 5.1 tops out at 128K output tokens on the synchronous Messages API, and it is not among the models listed for that header. The header, `output-300k-2026-03-24`, is a beta that applies on the Message Batches API, where it permits up to 300k output tokens for these models: Claude Opus 5.5, Claude Opus 5, Claude Opus 4.8, Claude Opus 4.7, Claude Opus 4.6, Claude Sonnet 5.5, Claude Sonnet 5, Claude Sonnet 4.6 and Claude Haiku 5.5.

The studio can either split the script across Claude Fable 5.1 responses or submit it as a batch request to a listed model with the header.